**Q: Yardi Matrix plugin for Claude: what can I search properties by, and does it cover rents?**

Three search criteria are named in the Yardi Matrix listing in the Claude marketplace: location, owner and risk profile. An investor could therefore look for properties in a given place, properties held by a particular owner, or properties that fit a certain risk profile.

Rents are covered too. The listing says the plugin can pull rent trends and occupancy metrics. Its tool list includes `search_properties`, `search_by_owner`, `calculate_risk_scores` and `Rent_Growth_Submarket_Comparison`, although the listing gives only the names of these tools and does not describe each one.